Subtitle files are the raw material of a video localization service, where Claude corrects typos line by line. The developer notices that some corrections never land: the line Claude wanted to change isn't in the file, yet the handler reports success anyway.

These corrections use the `str_replace` command of the text editor tool, which the Messages API names `str_replace_based_edit_tool`. The command needs an exact match for `old_str`, the text being replaced. If nothing in the file matches, the application should say so with an error `tool_result`, the block that carries a tool's outcome back to Claude:

```json
{
  "role": "user",
  "content": [
    {
      "type": "tool_result",
      "tool_use_id": "toolu_01A09q90qw90lq917835lq9",
      "content": "Error: No match found for replacement. Please check your text and try again.",
      "is_error": true
    }
  ]
}
```

The message names the failure and asks for the text to be checked, while `"is_error": true` flags the call as failed.